**Hourly incremental sync is dropping Artifacts**

*Experienced with ETL here. I tile my windows exactly: `gte` the last run's end, `lt` now. No gaps, no overlap, yet some Artifacts never arrive and there's no error. What am I missing?*

Exact tiling is the cause. The `updated_at` filters on `GET /v1/compliance/apps/code/artifacts` (Claude Compliance API) match an eventually-consistent index. When an item's index update lags its publish, it isn't visible while you query its window, and the next window starts after its timestamp, so it is silently skipped.

Apply a generous overlap margin between windows, starting each one well before the previous one ended, and dedupe the repeats by Artifact `id`. Artifacts with a null `updated_at` never match time filters, so only an unfiltered listing returns those.